Producing a Zoom Video SDK token in Python, in the Session Join Pattern guide of the partner-built Zoom plugin, ends with `jwt.encode(payload, sdk_secret, algorithm="HS256")`. Before that call, two optional claims, `session_key` and `user_identity`, enter the payload only if the caller supplied non-empty values; both default to an empty string. The function that does this work has the signature:

```python
def generate_video_sdk_jwt(sdk_key, sdk_secret, session_name, role_type=1, session_key="", user_identity=""):
```